Prophecy DataGPT, a plugin in the Claude marketplace, addresses data teams and IT as well as business users. Prophecy says these teams can review and approve the workflows that AI builds instead of rebuilding them. The company adds that the workflows are backed by open code kept in Git.